An operations manager at a small furniture wholesaler wants to set up an automation in her company's Tray account, which is hosted in the United States. She would rather describe the steps in ordinary sentences, try the result, and check that it holds together.

Tray iPaaS, a plugin in the Claude marketplace, addresses this. Its listing at claude.com/marketplace/plugins/tray-ipaas describes it this way: "Build, run, and validate Tray workflows in natural language." Those three verbs match her three needs: creating the workflow from a plain description, executing it, and confirming that it is valid.

One condition applies before she relies on it. The listing says the plugin is "For Tray workspaces in the US region." Her workspace is in that region, so it falls within the plugin's stated scope.